**External Storage in Anthropic Ruby SDK 2.13.0**

External Storage was added to the Admin API beta in Anthropic Ruby SDK 2.13.0, released on 2026-11-23. The same version added webhook events for two external storage conditions, failure and recovery. One further feature concerned a different area of the API: an error code was added to Message Batches creation.